A fitter snaps three pictures of a leaking machine: a puddle under the housing, a label on the failed part and a dim, blurry shot of the interior. He hopes they can speed things up.

The breakdown-diagnosis skill in Claude for Manufacturing reads technicians' photos for three things. The first is visible damage, leaks, scoring, discolouration and wear patterns. The second is part numbers on the failed component, which shortens the repair. The third is display readings and fault codes on the machine's own panel.

Claude is told to describe what is visible and never to assert a diagnosis from an unclear image; a blurry photo of a dark housing supports nothing. In the skill's sample response, Claude describes pooled fluid and discolouration, then says, "I can't tell from this image whether the fluid is coolant or hydraulic oil, and that distinction changes the diagnosis — worth a look."